A team that wants the pods of its Claude Enterprise MCP tunnel stack to run on tainted nodes sets `tolerations` in the Helm chart's values, and adds `nodeSelector` so the pods stay there. If the team deploys through Argo CD or `kubectl apply`, it follows the Helm steps unless tool-specific ones are provided. For a view of every value the chart offers, it passes the chart's address to `helm show values`.